**Reviewing a PR: one Go file, one Java file, both calling Claude through Google Cloud. How do I check they hit the same offering?**

Compare the Anthropic SDK client that each file sets up. There are two offerings, and each has its own name in each language:

| Anthropic SDK | Claude Models on Google Cloud (Anthropic managed) | Claude Models on Google Cloud (Google managed) |
| --- | --- | --- |
| Go | `googlecloud.NewClient()` | `vertex.WithGoogleAuth()` |
| Java | `GoogleCloudBackend` | `VertexBackend` |

The two files agree when their names sit in the same column. Go code with `googlecloud.NewClient()` pairs with Java code using `GoogleCloudBackend`, and both reach the Claude API that Anthropic operates. Go's `vertex.WithGoogleAuth()` pairs with Java's `VertexBackend` on Google's Agent Platform. Seeing `googlecloud.NewClient()` beside `VertexBackend` means the PR mixes the offerings.